**Our role has `AnthropicInferenceAccess` on Claude Platform on AWS. I assumed that covers everything an app does, so uploading files and creating agents should work too, right?**

No. That managed policy allows inference and reading, and it leaves out these capabilities:

- creating or deleting files
- managing skills
- managing user profiles
- changing workspaces
- managing encryption keys
- managing telemetry destinations
- any Claude Managed Agents write action, whether create, update, archive, delete, process, or rotate

A file upload is `POST /v1/files`, which needs the `CreateFile` action, and `AnthropicInferenceAccess` doesn't include it. For the agent side, `AnthropicLimitedAccess` is the managed policy that combines inference with every Claude Managed Agents action.